**Q: For Zoom web video, I believe Safari can do SharedArrayBuffer from version 15.2 on, including on iPhones. True? And what about the other browsers?**

That matches the HD Video Resolution guide in the partner-built Zoom plugin from Anthropic's knowledge-work-plugins repository. It lists Safari 15.2+ on macOS and iOS 15.2+ as the minimums for SharedArrayBuffer (SAB), the browser feature that Zoom Web SDKs need for sending 720p video and for gallery view. The guide adds a caution that Safari requires newer versions and may have limitations. For the other browsers, the minimum versions it gives are Chrome 68+, Edge 79+, Firefox 79+ and Opera 73+.